**The `products[]` filter**

`products[]` chooses which product surfaces are included in the Claude API's beta Get Cost By Dimension report. Leaving it out includes all products. The accepted values are `chat`, `chat_cowork_unified`, `claude_code`, `claude_console`, `claude_design`, `claude_in_chrome`, `claude_meetings`, `claude_tag`, `cowork`, `managed_agents_api`, `message_batches_api`, `messages_api`, `office_agent` and `science`. The endpoint needs a `read:analytics` API key or an Admin API key and is unavailable to organizations with HIPAA readiness enabled.

```http
GET /v1/organizations/analytics/cost?starting_at=2026-09-01T00:00:00Z&products[]=claude_code
anthropic-beta: analytics-usage-cost-2026-08-24
```